**How do we authenticate to Claude Models on Google Cloud (Anthropic managed)? I was about to start registering issuers.**

Use Google Cloud credentials and leave the issuer registration alone. The Workload Identity Federation setup for Google Cloud is unnecessary for Claude Models on Google Cloud (Anthropic managed).

That setup serves a different case: a workload on Cloud Run, Cloud Functions, App Engine, Compute Engine or GKE that calls the Claude API by exchanging its Google-signed identity token for a short-lived Claude API access token. It involves registering the `https://accounts.google.com` issuer with Anthropic and binding a Google service account to an Anthropic service account. With Claude Models on Google Cloud (Anthropic managed), none of those steps is needed, because Google Cloud credentials handle authentication.